**Showing gateway spend in dollars or percent in Claude Code**

Output such as `spend: $314.12 / $500` in Claude Code's status line, the script-driven bottom bar, compares dollars used with the limit set by a Claude apps gateway with spend limits. While dollar amounts are absent, the example script shows a percentage like `spend: 63%` instead. The values come from `used_usd`, `limit_usd` and `used_percentage` in `rate_limits.spend_limit`, available only after the first API response. In Node.js:

```javascript
const spend = data.rate_limits?.spend_limit;
if (spend?.used_percentage != null) {
    parts.push(spend.used_usd != null
        ? `spend: $${spend.used_usd} / $${spend.limit_usd}`
        : `spend: ${Math.round(spend.used_percentage)}%`);
}
```